Does a daily 8:00 PM job in New York drift to 7:00 PM or 9:00 PM when the clocks change? In Claude Managed Agents (beta) it does not. A scheduled deployment configured as below keeps firing at 8:00 PM on the local clock, whichever of EST or EDT is in effect.

```json
{ "type": "cron", "expression": "0 20 * * *", "timezone": "America/New_York" }
```

The behavior is called literal wall-clock matching, and it governs the cron schedules of scheduled deployments. Times in the 1–3 AM local window are where daylight saving transitions can cause a skip or a repeat.